A software developer has grown used to her individual Claude Pro subscription. She values getting through when traffic is heavy and trying new features early. Her company is about to move everyone onto a shared subscription, and she fears she will lose those perks in the switch.

She keeps them. The Claude Team plan, which Anthropic announced on May 1, 2024, includes all Claude Pro features. Anthropic listed this as "Everything in Pro" and named priority access during high-traffic periods, early access to new features and greater usage rates among the included features. Moving from Pro to the Team plan leaves those benefits in place, and the Team plan also provides greater usage per user than Pro does.